Searching the Admin API for a resource called "buckets" is the wrong approach for a platform working with Enterprise Frontier Safeguards (EFS). To see what a customer has registered, send `GET /v1/organizations/external_storage` and pass that customer's user profile ID in `user_profile_ids[]`, a filter that takes up to 10 IDs. The path reflects the name that the Admin API gives to these registered buckets, which is External Storage.